**`effortLevel` precedence across settings files**

`effortLevel` can be set at the top level of a Claude Code settings file or per model under `modelSettings`. Across files, Claude Code resolves each model separately. It uses the highest-precedence file that sets either a `modelSettings` level for that model or a top-level level that applies to it. An `effortLevel` in managed settings, for example, outranks a level you saved in user settings. The `--effort` flag is one of the other things that can override a saved level.